An end-to-end implementation of the Model Context Protocol's enterprise identity provider (IdP) authorization flow was cited at the GitHub repository https://github.com/oktadev/okta-cross-app-access-mcp. Alongside it, MCP implementations with some partners were described as still underway. Both served as the testing evidence in SEP-990, the proposal created on 2025-06-04 by Aaron Parecki. That proposal reflects the design when it was accepted, not any changes to MCP that came after finalization.